**Decision Guide: How Many Examples Does a Claude Prompt Need?**

An example in a Claude prompt is a sample input paired with the output it should produce. Three questions help settle whether to include examples, how many to use and which ones to pick.

**Does the task call for examples?**

Examples are particularly useful when any of these describes the task:

- There are corner cases or edge scenarios to capture.
- The output format is complex, such as a specific JSON structure.
- The response needs an exact style or tone.
- Some inputs are ambiguous, and Claude needs to see how to handle them.

**One example or several?**

| Approach | What the prompt contains | Purpose |
|---|---|---|
| One-shot | A single example | Establishes the pattern |
| Multi-shot | Multiple examples | Covers different scenarios |

Choose multi-shot when the prompt has to handle various edge cases, or when you want to show Claude different types of valid responses. A tweet classifier that must label both sincere and sarcastic tweets fits this description, because each kind of tweet is a separate scenario. When the goal is simply to establish the pattern that responses should follow, one-shot prompting does that with a single pair.

**Which examples belong in the prompt?**

Two criteria guide the selection. Include examples that address your most common failure cases: if sarcastic tweets are the inputs that most often get the wrong label, a sarcastic tweet with its correct label belongs in the prompt. Also keep every example relevant to the specific task. A prompt that generates meal plans for athletes should carry meal plan examples, and a prompt that classifies tweets should carry tweets with their labels.